`starting_date` is the required query parameter of the Claude API's beta Get Activity Summaries endpoint, `GET /v1/organizations/analytics/summaries`. It takes a UTC date written as YYYY-MM-DD and marks the inclusive start of the range, so the named day is part of the results. The earliest accepted value is 2026-01-01. The endpoint is open to Claude Enterprise organizations using an API key with the `read:analytics` scope.

```bash
curl -G https://api.anthropic.com/v1/organizations/analytics/summaries \
    -H "Authorization: Bearer $ANTHROPIC_API_KEY" \
    -d 'starting_date=2026-09-01'
```